Opening only `SKILL.md` is not enough when vetting an Agent Skill for enterprise use. The reviewer also goes through every referenced markdown file and any bundled scripts or resources, so that nothing in the directory is left unread. Third-party Skills and Skills from internal contributors get the same treatment. This full read begins the eight-step review checklist.